**What the end of Claude Opus 4.1 meant for API users**

Claude Opus 4.1 was retired on August 5, 2026. From then on, all Claude API requests that named its model ID returned an error:

```
claude-opus-4-1-20250805
```

Anthropic recommended Claude Opus 5 as the upgrade. Researchers had a separate route: they could request ongoing access to Claude Opus 4.1 through the External Researcher Access Program.